Where a document gets written, and what goes in it, is decided in the claude-for-legal regulatory-legal plugin by the substantive skill producing it, which learns from the file-management layer only which matter folder is active. Whether files from different matters may be read together is governed by the `Cross-matter context:` flag, which that layer reads and follows without judging appropriateness itself. The layer that neither routes outputs automatically nor makes the cross-matter call is the matter-workspace skill.